A notification in Gmail when someone opens a published web site is one feature claimed for a Claude marketplace plugin that shares HTML made in Claude. The same listing promises that pages can be hosted by direct upload on the user's domain, built from custom HTML templates, and created from a mobile device. The plugin making these claims is Send.